# Troubleshooting: old Claude Code transcripts are still on disk

**Symptom.** Transcripts under `~/.claude/projects/` are older than your `cleanupPeriodDays` value, yet they haven't been removed. That setting drives Claude Code's retention sweep, the age-based cleanup of session data. Its default is 30 days.

**Check 1: Were recent runs in bare mode?** A session launched as `claude -p` with the `--bare` flag doesn't run the sweep, so that session removes nothing by age.

**Check 2: Is the sweep paused?** Claude Code pauses the sweep whenever it can't safely work out the retention period. The `retention_sweep` event gives the reason. Run `/status` too. It shows a warning in two cases: a settings file can't be read or parsed, or there are settings errors while `cleanupPeriodDays` or `desktopSessionCleanupPeriodDays` is set. The warning stays until you fix the cause.

**Check 3: Does your organization set the period?** If managed settings supply `cleanupPeriodDays`, errors in a lower-priority settings file don't stop the sweep. Claude Code runs it at the managed value, so a broken personal or project file isn't the explanation in that case.

**Check 4: Did the sessions come from Claude Desktop?** Transcripts of sessions you started or last continued in Claude Desktop's Code tab are kept at any age by default. To give them a limit, use `desktopSessionCleanupPeriodDays`, and confirm that your version meets that setting's version requirement. The exception is an organization whose configuration requires deletion, for example because `cleanupPeriodDays` from managed settings is in effect or the HIPAA configuration applies to your sessions. Claude Code then ignores any limit and deletes Code tab transcripts after `cleanupPeriodDays`.